A runtime error in an agent's function can come from a tool input that lacks a required field or has the wrong type, such as the string `"2"` in place of the number `2`. Claude might return inputs like these when a tool is defined without strict mode. Since dependable agents need guaranteed conformance to the schema, the Claude API offers strict tool use, set with `strict: true` on the tool definition.